A phase, in Claude Managed Agents dynamic workflows (beta), is a named stage of a workflow run. A workflow is a program that an agent writes to run many agents, and it can divide its work into phases. "Read the contracts" is an example of a phase name. Phase events are how you follow a run's progress, and each workflow that the agent writes has its own phases and agents.